**Q: Writing a parser for Anthropic's cost report. The amounts are strings. Do I just cast them to numbers and put a dollar sign in front?**

Casting isn't enough, because the unit is cents. The legacy Cost API (`/v1/organizations/cost_report`, for Claude Console organizations) reports all costs in USD as decimal strings in the lowest unit. A value of `"4275"` means $42.75, not $4,275.

Parse the string, then divide by 100 before showing dollars. In Python:

```python
from decimal import Decimal

cents = Decimal("4275")
dollars = cents / 100  # Decimal("42.75")
```

If a budget threshold in your code is written in dollars, convert one side so that both numbers use the same unit before you compare them.